**Keeping files and credentials apart between agents**

Suppose an agent that reads untrusted webpages should not share files or credentials with an agent that changes records. Assigning the two roles inside one Claude Managed Agents (beta) multiagent session does not achieve this, because the sandbox, its files and the vault credentials are common to all agents there; only tool sets and conversations differ. The design that separates them further hands nothing but fixed fields, an order ID for example, from one side to the other through your application. It uses two sessions with separate environments and separate vaults.